# Comparison: what the client owes each kind of tool call

How many replies a tool call needs depends on the event type and on its `evaluated_permission` field. The table applies to a Python SDK client on a Claude Managed Agents session with async tools turned on at creation.

| Event | Permission | What the client sends |
|---|---|---|
| `agent.custom_tool_use` | `allow` | a `user.custom_tool_result` |
| `agent.custom_tool_use` | `ask` | a `user.tool_confirmation`, then a `user.custom_tool_result` after the echoed `"allow"` and the tool run |
| `agent.tool_use` or `agent.mcp_tool_use` | `ask` | the confirmation only |
| `agent.custom_tool_use` | unrecognized value | nothing; the client stops with a `RuntimeError` |

The two replies name the call differently. A confirmation has `tool_use_id` and `result`, while a result has `custom_tool_use_id`, `content` and `is_error`.

Both go out through one helper with extra retries, because a call without an answer keeps waiting. The opening `user.message` uses a plain `client.beta.sessions.events.send` call instead.

```python
def send(reply) -> None:
    client.with_options(max_retries=100).beta.sessions.events.send(session.id, events=[reply])
```

Failures in your own code still produce a reply. If your `approve(call)` function raises, the confirmation says `"deny"`, and the function itself should deny when nobody is attending. If your tool raises, the exception becomes text that the agent reads:

```python
try:
    text, is_error = run_custom_tool(call) or "(no output)", False
except Exception as error:
    text, is_error = f"{call.name} failed: {error}", True
send({
    "type": "user.custom_tool_result",
    "custom_tool_use_id": call.id,
    "content": [{"type": "text", "text": text}],
    "is_error": is_error,
})
```

A tool that succeeds and returns nothing is reported with the text "(no output)" and `is_error` False.